**`ExternalKeys.List` and `ExternalKeys.Delete` (Anthropic Go SDK, beta)**

`client.Beta.Organization.ExternalKeys.List` accepts an `anthropic.BetaOrganizationExternalKeyListParams` query, calls GET /v1/organizations/external_keys, and returns `*pagination.PageCursor[anthropic.BetaExternalKey]`. `client.Beta.Organization.ExternalKeys.Delete` accepts an `externalKeyID` string, calls DELETE /v1/organizations/external_keys/{external_key_id}, and returns its own response type, `*anthropic.BetaOrganizationExternalKeyDeleteResponse`. Both methods belong to the beta organization API of the Anthropic Go SDK.

```go
client.Beta.Organization.ExternalKeys.List(ctx context.Context, query anthropic.BetaOrganizationExternalKeyListParams) (*pagination.PageCursor[anthropic.BetaExternalKey], error)
client.Beta.Organization.ExternalKeys.Delete(ctx context.Context, externalKeyID string) (*anthropic.BetaOrganizationExternalKeyDeleteResponse, error)
```